**Runbook: handing a long-lived Claude Managed Agents session a fresh token and a new task (Python)**

This procedure is for an operator who looks after a Claude Managed Agents session (beta) with one GitHub repository mounted. A new GitHub token has been issued, and a fix is waiting. `client` is the Python SDK client and `session` is the existing session.

**Step 1. Confirm that the repository itself is unchanged.** Mounted repositories stay with a session from creation to its end. If the task calls for a different or additional repository, stop here and create a new session with the right `resources`.

**Step 2. Swap the token.** Look up the resource ID, then send the new value:

```python
listed = client.beta.sessions.resources.list(session.id)
repo_resource_id = listed.data[0].id
print(repo_resource_id)  # "sesrsc_01ABC..."

client.beta.sessions.resources.update(
    repo_resource_id,
    session_id=session.id,
    authorization_token="ghp_your_new_github_token",
)
```

Index `0` selects the first listed resource, which suits a session whose only resource is the repository. Creating pull requests calls for a token with the `repo` scope.

**Step 3. Check the agent definition.** The agent should declare the GitHub MCP server, the connection through which it can create branches, commit changes and push them on the way to a pull request.

**Step 4. Send the task.** Instructions go in as plain text inside a `user.message` event:

```python
client.beta.sessions.events.send(
    session.id,
    events=[
        {
            "type": "user.message",
            "content": [
                {
                    "type": "text",
                    "text": "Fix the type error in src/utils.ts, commit it to a new branch, and push it.",
                },
            ],
        },
    ],
)
```

**Step 5. Watch the session event stream** to follow the agent's progress and steer it if needed.